**Using AWS credentials to list Managed Agents versions on Amazon Bedrock**

With an AWS access key ID, a secret access key and a session token in shell variables, curl can sign a request that reads an agent's versions from Managed Agents (beta) on Amazon Bedrock. The two keys are joined by a colon, the token travels in its own header, and the Region appears in the signing string:

```bash
--aws-sigv4 "aws:amz:$AWS_REGION:bedrock" \
--user "$AWS_ACCESS_KEY_ID:$AWS_SECRET_ACCESS_KEY" \
-H "x-amz-security-token: $AWS_SESSION_TOKEN"
```

This method is AWS SigV4 signing, which the Claude API's curl example for List Agent Versions uses.